**`cost.list` with `group_by=["tags.claude_apps[cost_code]"]` (Python SDK)**

In the Python SDK, `client.beta.organization.analytics.cost.list` with this grouping returns cost for each `cost_code` value across projects, chats and sessions. The range below is December 2026.

```python
client = anthropic.Anthropic()

rows = client.beta.organization.analytics.cost.list(
    starting_at="2026-12-01T00:00:00Z",
    ending_at="2027-01-01T00:00:00Z",
    group_by=["tags.claude_apps[cost_code]"],
    limit=1000,
)
```

`ANTHROPIC_API_KEY` has to hold an Analytics API key. Swap `cost_code` for your tag key and leave `claude_apps` exactly as it is. This Usage and Cost Analytics API report is in beta for eligible Claude Enterprise organizations.